**Q: With the simplest Claude Code Action review setup, when does it fire, and what do I see afterwards?**

The basic automatic review workflow, the one without progress tracking in the Claude Code Action solutions guide, uses this trigger:

```yaml
on:
  pull_request:
    types: [opened, synchronize]
```

`opened` covers a newly created pull request, and `synchronize` means new commits, so the review runs again when the pull request is updated. The guide's expected output is that Claude posts review comments directly to the pull request, with inline annotations where appropriate. This version does not set `track_progress: true`, the option that adds tracking comments. Pull requests from forks are skipped unless `allow_fork_prs` is `true`.